Two co-founders of a small insurance-quoting startup disagree. One wants their automation to act freely on every case, and the other wants a person to approve every single step.

Anthropic's article "Building AI agents for startups", published November 3, 2025, rejects both extremes. Its recommendation is to keep humans in the loop where it matters. Autonomy is powerful, Anthropic writes, but some decisions require human judgment. The design it advises is for AI agents to flag specific situations for approval, rather than proceeding automatically on everything or on nothing. For the co-founders, the practical task becomes deciding which situations call for a person's judgment and building the agent to raise those for approval, while it proceeds by itself on the others.